# Smallest working Claude program for a recipe site

Before wiring Claude into a recipe website's Rust backend, a developer wants one short program that sends a question and prints the answer. The Anthropic Rust SDK (in beta; minor releases before 1.0 can break code) does this in four steps: create a client, build the parameters, send them, read the text.

```rust
use anthropic::{
    Client,
    types::messages::{MessageCreateParams, MessageParam, Model},
};

#[tokio::main]
async fn main() -> anthropic::Result<()> {
    let client = Client::from_env()?;

    let params = MessageCreateParams::builder()
        .model(Model::ClaudeOpus5_6)
        .max_tokens(1024)
        .messages([MessageParam::user("Suggest a substitute for buttermilk.")])
        .build();
    let message = client.messages().create(params).await?;
    println!("{}", message.text());
    Ok(())
}
```

`Client::from_env()?` makes the client. `MessageCreateParams`, `MessageParam` and `Model` all live in `anthropic::types::messages`. The call `client.messages().create(params)` is awaited, and `message.text()` yields the reply's text. Returning `anthropic::Result<()>` from `main` lets `?` pass SDK errors upward.